**Timeline: the fictional incident INC-2017 in anthropics/oncall-kit**

Anthropic's On-Call Kit, the GitHub repository `anthropics/oncall-kit`, contains test fixtures under `test-fixtures/corpus/threads/`. One of them, `INC-2017.md`, carries the heading "INC-2017 — 2026-06-04 (FICTIONAL — test fixture)", so the incident it describes is invented rather than a record of a real outage. The file reads as a chat log between an automated poster, alerts-bot, and one responder, Mel Ortiz.

1. **Alert, 2026-06-04 13:31.** alerts-bot reports `mq-depth` firing and points to #ci-alerts.
2. **Acknowledgement.** Mel Ortiz replies "on it."
3. **First guess, discarded.** Ortiz wonders whether upstream CI is slow, finds pipeline durations normal, and turns to the coordinator.
4. **Investigation.** Ortiz looks at the `mq.depth` panel and searches the coordinator logs:

```
grep 'lease\|lock' coordinator.log
```

5. **Deploy check.** Using the releases feed, Ortiz checks whether a deploy touched the coordinator during the window.
6. **Root cause.** The thread states it as "depth growth from mass-retry storm after infra blip."
7. **Fix.** Ortiz pauses retries and reports "drained."
8. **Resolution, +38m.** Metrics are back to baseline and Ortiz resolves the incident.

The alert name uses a hyphen (`mq-depth`), while the dashboard panel uses a dot (`mq.depth`). The full arc, from alert through a wrong first hypothesis, evidence gathering, diagnosis and fix to closure, fits in eight messages.